**Q: Does it matter what kind of claude.ai account I have if I want my history in Claude Desktop on 3P? I have a personal one and one through work.**

It matters. Personal claude.ai accounts can always export. For a Team or Enterprise workspace, an owner of that workspace must have enabled member data export, the setting that lets members export their own conversations. It is off by default, and it can't be turned on in a HIPAA-ready organization.

Your Claude Desktop on third-party (3P) administrator's settings apply too. The import wizard must be turned on, and if the administrator has listed permitted organizations in `allowedOrganizationUuids` under `claudeAiImport`, a sign-in to your personal account or to an unlisted organization is refused.